# Questions and answers: a health-check loop with programmatic tool calling

An application gives `claude-opus-5-6` a `check_health` tool through programmatic tool calling, the Claude API feature that lets Claude's code call custom tools from a code execution container (version `code_execution_20260120` or later). Suppose the model writes this Python:

```python
endpoints = ["us-east", "eu-west", "apac"]
for endpoint in endpoints:
    status = await check_health({"endpoint": endpoint})
    if status == "healthy":
        print(f"Found healthy endpoint: {endpoint}")
        break
```

**Will my application be asked about all three endpoints?**
Only if the first two are not healthy. The `break` ends the loop at the first `"healthy"` status. If `us-east` passes, `eu-west` and `apac` are never requested.

**How do I recognize a request that came from this script?**
Look at the `caller` object on the `tool_use` block. Its `type` names the code execution version, and `tool_id` identifies the code execution that made the call:

```json
{
  "type": "tool_use",
  "id": "toolu_abc123",
  "name": "check_health",
  "input": { "endpoint": "us-east" },
  "caller": {
    "type": "code_execution_20260120",
    "tool_id": "srvtoolu_xyz789"
  }
}
```

**What if an endpoint hangs while I probe it?**
The pending call times out when no result arrives in about 4 minutes. Avoid that by giving your `check_health` implementation its own timeout. For any tool that does lengthy work, consider splitting the operation into smaller pieces.

**The response shows `invalid_tool_input`. What does it refer to?**
That value is the `error_code` on a `code_execution_tool_result` error block within the response. It reports that invalid parameters were passed to the code execution tool.